**Q: My Claude Code skill keeps kicking in on requests that have nothing to do with it. How do I rein it in?**

There are two fixes, depending on whether Claude should ever choose the skill itself.

If automatic use is still welcome for the right requests, make the `description` in `SKILL.md` more specific so that it covers less ground.

If you want the skill to run only when you call it, add this line to its frontmatter:

```yaml
disable-model-invocation: true
```

With that field set, invocation is manual only: Claude stops starting the skill on its own, and you run it by typing `/skill-name`.